**Briefing for Approvers: Entries Routed by Type, and Errors to Watch For**

**Subject.** This briefing covers approval routing and selected errors from the `journal-entry-prep` skill, which belongs to the Finance & Accounting plugin in Anthropic's knowledge-work-plugins repository.

**Routing that ignores the amount.** Three rows of the skill's typical approval matrix apply at any amount. Standard recurring entries go to the accounting manager. Top-side or consolidation entries go to the controller or above, and so do out-of-period adjustments. Where the matrix does use dollar thresholds, the skill notes that an organization should base them on its materiality and risk tolerance.

**Timing.** Two of the skill's common errors involve periods, and they are listed separately. In a wrong-period error, the entry is posted to a period that is incorrect or already closed. In a cut-off error, the delivery or service date shows that the transaction was recorded in the wrong period.

**Repetition.** A duplicate entry records the same transaction twice. The skill's instruction is to check for duplicates before posting.

**Entries between entities.** When one entity books an entry with another and no corresponding elimination exists, the skill calls the error a missing intercompany elimination.

**Capitalizing versus expensing.** Approvers should look in both directions. Some expenses should have been capitalized, and some capitalized items should have been expensed. The skill counts both as capitalization errors.

**Limits.** The skill assists with journal entry workflows and does not provide financial advice. It says all entries should be reviewed by qualified financial professionals before posting.